To pull connector usage for one specific day, a Claude Enterprise organization passes that day in UTC, formatted YYYY-MM-DD, to the Claude API's Get Connector Usage endpoint using a key with the `read:analytics` scope. The earliest day accepted is 2026-01-01. The optional query parameter that carries it is `date`, and it must not be sent together with the range parameter `starting_date`.

```
GET /v1/organizations/analytics/connectors?date=2026-01-01
```